**Q: §11 Securities Act elements in the claude-for-legal claim-chart templates?**

Three baseline elements appear in the element templates for the claim-chart skill in Anthropic's claude-for-legal repository:

1. Acquisition of a security issued pursuant to a registration statement.
2. A material misrepresentation or omission in that registration statement.
3. Tracing, meaning that the plaintiff's shares are traceable to the allegedly defective registration statement.

The §11 template adds a caveat with three points: the issuer faces strict liability, underwriters and directors have due diligence defenses, and damages are statutorily defined. Like every list in the file, this one is a baseline and not the controlling law, so check it against the governing statute or the applicable pattern jury instruction before you map evidence to it.